"Use this template and customize as needed" gives Claude a starting pattern together with permission to depart from it. In a Skill section titled "Generate report", that sentence introduces a Python function:

```python
def generate_report(data, format="markdown", include_charts=True):
```

Such wording is appropriate if one pattern is preferred, if a degree of variation does no harm, or if configuration changes how the task behaves. Agent Skill authors call this middle level, written as pseudocode or as scripts that take parameters, medium freedom.